**How to set up a morning brief in Claude Tag**

A routine in Claude Tag is scheduled work that Claude carries out. When you create one in a direct message (DM) with Claude, it posts to you alone. A morning brief drawn from the channels you follow takes about 10 minutes to set up, then a minute each morning.

1. **Open a DM with Claude and say hello.** If Claude asks you to connect your Claude account, follow the prompt.

2. **Say what matters.** Name the channels where your work happens and the people whose messages matter most. You can also have Claude work out the channel list by sending this:

   ```
   @Claude search the workspace and tell me what you find about me, my work and my priorities, then propose the channels you should watch for me.
   ```

   Claude replies with a proposed list of channels to follow.

3. **Request the brief in one message.** State when it should come, what to watch, and what to bring back.

4. **Sharpen it after the first delivery.** Reply in the brief's thread with what would make it more useful. Feedback can address:
   - format: "more scannable, always include links"
   - something to track over time: "each week, count how many questions in #sales-requests went unanswered for a day"
   - priority: "messages from [names] first; skip routine posts in [channel]"

5. **Ask Claude to update the routine** with that feedback, so that the next brief reflects it.

Setup is complete when a brief has arrived in your DM and you have tailored it once to fit how you like to work.